**Prompt cache misses right after the first slow tool call**

Our Messages API agent on `claude-opus-5-6` uses async tools. To keep requests lean, we insert the `wait_20261101` entry only on the request that carries the first running result. That request loses the cache. Related?

**Answer:** Yes. Inserting the wait tool partway through a conversation changes `tools`, and that change invalidates the prompt cache. It can also affect earlier thinking blocks. Put the entry in `tools` on the conversation's first request, before anything slow has happened, and keep it on every later request that sends `tools`:

```json
{ "type": "wait_20261101", "name": "wait" }
```

With the entry present from the start, Claude can call `wait` even when nothing is running, so your loop has to answer those calls too.